# Decision guide: handling lost, refused and failed work in the Claude Agent SDK for Python

Pick the entry that matches the risk in your application.

**Claude starts background sub-agents, and you need their output.** Enable `wait_for_background_agents`, which arrived in 0.2.194. A `ResultMessage` then no longer ends reading while those helper agents are running: `receive_response()` stays open and yields results as they finish. Skipping the option risks silent loss of that work on `disconnect()`.

**You want to know when a busy CLI was shut down.** Watch the logs. Version 0.2.194 began writing a warning when the SDK must stop a CLI that is still running.

**Auto permission mode refuses calls because its safety check is unreachable.** Refusal is what happens by default to tool calls that need the check. If a person is available to decide, switch on `ask_when_auto_mode_cannot_check` (added in 0.2.194, off by default). The calls are then handed to the `can_use_tool` permission callback, and `context.auto_mode_unchecked` is `True`.

**Different failures need different handling.** Catch `ResultError`, exported in 0.2.140 as a subclass of `ProcessError`. The SDK raises it, in place of a bare "exit code 1" error, when the CLI exits following a terminal error result. Branch on what it carries instead of matching strings: `subtype`, `errors`, `result`, `api_error_status`, `terminal_reason`, `session_id` and the raw `data` dict.

**Users can undo their last prompt.** Combine two `ClaudeAgentOptions` settings introduced in 0.2.137. Set `resume_session_at` to fork at an earlier transcript entry, and add `resume_drops_turn` to validate that nothing outside one specific turn is discarded. The rewind then does not silently drop unobserved messages.